Pulling the words out of a streamed Claude event on Amazon Bedrock takes two steps in Python. Step one confirms that the event is a text-carrying one by testing for the `contentBlockDelta` key. Step two goes three levels down, through `contentBlockDelta`, then `delta`, then `text`. For events yielded by `converse_stream`, that lookup is written `event["contentBlockDelta"]["delta"]["text"]`:

```python
response = client.converse_stream(messages=messages, modelId=model_id)

for event in response["stream"]:
    if "contentBlockDelta" in event:
        chunk = event["contentBlockDelta"]["delta"]["text"]
```

The variable `client` is the Bedrock client and `model_id` is the Claude model ID.